**`memory_sync_deletions`**

`memory_sync_deletions` (Python), `memorySyncDeletions` (TypeScript) and `MemorySyncDeletions` (Go) name the delete-propagation option of `EnvironmentWorker` in Claude Managed Agents (beta) self-hosted sandboxes. It has three modes. `"enabled"`, the default, removes a file from the memory store after a later sync confirms that it is still gone. `"log_only"` logs what would be removed. `"disabled"` never deletes from the store. Uploads and downloads work the same under every mode.